**The anthropics/healthcare marketplace and prior authorization review**

To get initial checks on prior authorization request packets inside Claude Code, a user begins by adding the `anthropics/healthcare` plugin marketplace:

```
/plugin marketplace add anthropics/healthcare
```

A second command then performs the install:

```
/plugin install prior-auth-review@healthcare
```

What this pair of commands installs is the Prior Auth Review sample skill, a starting point meant to be customized, whose checks a human reviewer verifies.